**The `anthropic-token` volume in an EKS Pod spec**

`anthropic-token` is an example name for the projected volume that delivers the identity token for Claude API Workload Identity Federation to an EKS pod:

```yaml
volumes:
  - name: anthropic-token
    projected:
      sources:
        - serviceAccountToken:
            audience: https://api.anthropic.com
            expirationSeconds: 600
            path: token
```

The container mounts it with `mountPath: /var/run/secrets/anthropic.com` and `readOnly: true`. Joining that directory with `path: token` gives `/var/run/secrets/anthropic.com/token`, which is the value to assign to `ANTHROPIC_IDENTITY_TOKEN_FILE`.